Film-festival programmers query a Ruby assistant whose tool fetches submission synopses. Its developer wants to alter what the tool produced before Claude reads it and has looked in vain for a method that hands those outputs over.

The Claude Ruby SDK's tool runner, a beta helper that executes tools and tracks the conversation, has no hook that returns tool results. They are still reachable, through timing. By the time `runner.next_message` returns, the runner has added the turn's results as the last entry in `runner.params[:messages]`:

```ruby
message = runner.next_message
tool_results_message = runner.params[:messages].last
```

Edit the `:tool_result` blocks in that entry straight away, before the next request sends them to Claude. Confirm first that its `:role` is `:user` and its `:content` is an Array. Transforming output and adding `cache_control` for prompt caching are the typical reasons for doing this.